If a request for a single MCP tunnel on Anthropic's Admin API fails with HTTP status 403, the response body's `error.details.error_code` field is the place to look. The code listed for that status on Get Tunnel (`GET /v1/organizations/tunnels/{tunnel_id}`) is `sandbox_egress_restricted`. Error handling should also allow for the Claude API's general HTTP errors, which any method may return. Get Tunnel itself is deprecated and will be removed after a migration window.